`CLAUDE_CODE_DISABLE_FILE_MENTIONS` is a Claude Code variable that, when set to `1`, stops `@` references from including file contents and directory listings. Claude instead gets the referenced paths plus a note to read them with its file tools.

```text
CLAUDE_CODE_DISABLE_FILE_MENTIONS=1
```

Set it in the shell, or in the `env` block of user settings or managed settings. It requires Claude Code v2.1.299 or later, and Claude Code ignores it in project and local settings.